A graphic designer who debates on weekends has Claude building her a practice tool, and she wants it to look like something she would enjoy opening. She has a clear taste in her head but isn't sure how to get it across.

The tool is an artifact, an interactive tool that Claude builds, and its styling can be customized through what she tells Claude. One route is description: she names her favorite brands, design works or aesthetic preferences. The other is to paste in code snippets from designs she likes. A description can be quite specific. A prompt for a debate simulator can say, for example: "The artifact's design should be offwhite with grayscale foundation with desaturated watercolor punctuation and analog fidelity through blueprint grids and paper textures."